**Q: When Anthropic measured Terminal-Bench 3 costs on Claude Managed Agents, was that with the stock built-in tools?**

No. The runs replaced the platform's built-in tools with two custom ones, a shell and a file editor. The evaluation harness executed both inside each task's own container. Otherwise, Claude Managed Agents used its default settings for external accounts.

Terminal-Bench 3 is a public terminal-agent benchmark. Anthropic ran its 74 tasks twice per model at `high` effort on August 27 to 28, 2026, which gives 148 attempts per model. Costs were re-priced request by request from usage records, at list prices with the 5-minute prompt cache lifetime.